**Fields on `advisor_result`**

*Defining types for our client. What does the `advisor_result` variant carry, and when does it appear?*

It has two fields, `text` and `stop_reason`. In the Claude API advisor tool (beta), `advisor_result` is one possible type for the `content` of an `advisor_tool_result` block. It appears when the advisor, the model named in the tool definition, returns plaintext advice. Claude Opus 4.8 is one such advisor.

`text` holds the readable advice. `stop_reason` is `"max_tokens"` when the advisor hits the optional `max_tokens` cap on the tool definition. Model `text` as belonging to this variant alone: an encrypting advisor such as Claude Opus 5.6 returns `advisor_redacted_result` with `encrypted_content` in its place, and a failed consultation returns `advisor_tool_result_error` with `error_code`.